Sunita runs a nightly job that copies a public list of Model Context Protocol (MCP) servers into a dashboard. One morning a server that her colleagues use is missing from the results, and she wants to know whether its details can still be fetched.

A likely explanation is that the publisher changed the server's status to `deleted` in the MCP Registry. Servers with that status are hidden from the default API listings, so an ordinary request no longer returns them. They can still be retrieved by adding `include_deleted=true` to the request, because deletion hides a server from discovery and preserves its historical record.

Sunita can rerun her request with `include_deleted=true` to see whether the entry comes back. The MCP Registry is also in preview, and data resets may occur before general availability.